**Q: I've done a fair bit of browser automation, and I assumed that if nobody was signed in to DocuSign, Claude's job-post-builder run would just hit an obvious login error and stop. So why bother with a separate login check?**

That assumption doesn't hold, according to the `gotchas.md` file of the job-post-builder skill in Anthropic's small-business plugin. The file says DocuSign redirects unauthenticated sessions silently. Automation that skips the login check carries on, tries to click UI elements that don't exist, and fails mid-flow with no clear error. For that reason the file has Claude check for a login screen right after it navigates to DocuSign, and pause for the user to log in if a prompt shows up.